**New to this: I have a PDF on my disk and want to get it into Claude from a Ruby script. What's the call, and what do I get back?**

Use the Claude Files API through `client.files.upload` in the Anthropic Ruby SDK (1.64.0 or later, no beta header). Load Ruby's `pathname` library, wrap the path in `Pathname`, and put that inside an `Anthropic::FilePart` along with the content type:

```ruby
require "pathname"

file = client.files.upload(
  file: Anthropic::FilePart.new(Pathname("report.pdf"), content_type: "application/pdf")
)

file.id
```

The call returns an object whose `id` identifies the uploaded file. Keep that value, because `file.id` is what you pass as `file_id` when a message refers to the PDF. The `Pathname` wrapper matters: a plain string would be sent as the contents of the file.